The Tournament Bracket Maker plugin for Claude includes two components, according to its marketplace listing on claude.com. One is Pagespool for Graphviz, which connects to api.pagespool.com. The other is named tournament-bracket-maker. The plugin as a whole takes teams or players from the user and returns a tournament bracket to print.